**Messages Batches API and the code execution tool**

The Messages Batches API accepts requests that include Claude's code execution tool, which runs Bash commands and file operations in a sandboxed container. Pricing for the tool does not change in a batch. A code execution tool call made through the Messages Batches API is priced the same as a code execution tool call in a regular Messages API request.